`"type": "oauth_token"` is one of three entries in the JSON credentials file that gives a sandboxed agent a Linked billing customer's OAuth access token (Claude Platform OAuth, beta). The other two are `access_token` and `expires_at`. The file lives at `<config_dir>/credentials/<profile>.json`. Only write a token that still has more than 30 seconds before its `expires_at`. In Python, the content is:

```python
body = {"type": "oauth_token", "access_token": token, "expires_at": expires_at}
```